**We run a mix of Macs, Linux workstations and Windows laptops. I assumed the Claude Desktop Code sandbox works identically on all of them. True?**

No, it varies by platform, so check every kind of machine that runs Code sessions.

- **macOS:** both the network sandbox and the filesystem sandbox apply to shell commands.
- **Linux devices and Linux SSH hosts:** the sandboxes depend on two packages, `bubblewrap` and `socat`. If they are missing, commands run unsandboxed.
- **Windows devices:** Claude Code does not sandbox shell commands. WSL sessions under `allowedWorkspaceFolders` follow their own requirements.

Your configuration can also switch both sandboxes off, so being on macOS is not enough if the keys `allowedEgressHosts` and `allowedWorkspaceFolders` are set in a way that enables neither.